**I figured "Diligence" in Anthropic's educator course just meant proofreading what the AI writes. Is that all there is to it?**

Checking the output is only one part. In "AI Fluency for educators" on Claude Academy, Diligence is one of the 4Ds of the AI Fluency Framework, alongside Delegation, Description, and Discernment. Practicing it in AI-assisted course development involves three activities: verifying accuracy, documenting AI's role, and maintaining academic integrity. If you developed an assessment with an AI's help, Diligence would have you confirm that the content is correct, record what part the AI played, and uphold academic integrity in the work.